To have the organization's policy server see a tool call before it runs, an Enterprise organization needs one setting in addition to enabling inference hooks. Inference hooks already routes each prompt to that self-hosted server before Claude generates a response. Tool calls are sent to it as well, ahead of running, when "Validate tool calls" is switched on.